`headers_wo` is an optional argument of the `anthropic_beta_telemetry_destination` resource in the Anthropic Terraform provider. It is a map of strings, marked sensitive and write-only, holding request headers that the API sends with every delivery to the OpenTelemetry destination. Typically it carries the collector's authentication header, such as `authorization`, shown here with a placeholder value:

```terraform
headers_wo = { authorization = "..." }
```

The API never returns the header values. Reads show only `header_names`.